**Our Claude Tag sessions from Slack run on a self-hosted runner pool, so I've been assuming the Compliance API can't return those transcripts. Is that right?**

No, that assumption is mistaken. The Compliance API's remote session endpoints return transcripts of Claude Tag sessions started in Slack, and Anthropic states that this includes sessions on a self-hosted runner pool. Running the sessions on your own pool therefore does not take them out of what those endpoints return. The capability was announced on November 3, 2026 as a beta for Claude Enterprise organizations, so it applies to you if your organization is on a Claude Enterprise account.